`subTransactionRollupRule` is the GraphQL query that the tres-rollup-rules skill, part of the TRES Finance plugin for Claude Code, runs in its inventory step to fetch existing rollup rules. A rollup rule consolidates repetitive sub-transactions into one entry per interval.

```graphql
query ExistingRules { subTransactionRollupRule { totalCount results { id name interval status startDate endDate createdBy lastSuccessfulRunAt rule } } }
```

Among the returned fields, `rule` is the JSON config. Its keys include `internal_account_id`, `asset_id`, `platform`, `balance_factor` and `fees`.